# Configuration review: a second Google Cloud identity in a Claude Tag bundle

An admin asked for a review of this plan for Claude Tag's **Federated agent access**. Both connections go in the same bundle.

```
Existing connection, Allowed hosts:     *.googleapis.com
New connection, Allowed Google hosts:   storage.googleapis.com
Test plan: reuse the thread that has been open since this morning
```

**Comment 1: the hosts overlap.** The wildcard `*.googleapis.com` covers every subdomain, and `storage.googleapis.com` is one of them. The bare `googleapis.com` is not covered by it. The **Connect a Google Cloud identity** dialog will show "`<name>` already covers `<host>` in this bundle, so Claude would never use this connection for the hosts they share. Change the hosts or choose another bundle."

**Comment 2: a different service account doesn't help.** For each request, Claude takes the first connection in the bundle whose hosts match. The dialog blocks the overlap whatever the provider or service account.

**Comment 3: pick a fix.** Since the new identity is meant to handle this host, first open the existing connection's **Edit connection** dialog and narrow its **Allowed hosts**. The alternatives are choosing another bundle, or removing the shared host from the new connection's **Allowed Google hosts**.

**Comment 4: change the test plan.** A thread that started before the connection was added isn't told about it. Start a new thread. If the morning thread must continue, ask Claude for the service by name or send `@Claude !restart` there.

**Comment 5: verify the channel.** Before suspecting federation, confirm that the connection applies to the test channel. Gateways need one more check, which is that the scope's custom instructions name the gateway's address so that Claude knows it exists.